**Why plain MCP parameter headers are not Base64**

Network intermediaries are meant to route and filter Model Context Protocol (MCP) traffic by reading headers directly. If a region name in an `Mcp-Param-{Name}` header were Base64 like every other value, a load balancer would have to decode it before inspecting it, and all values would be opaque. SEP-2243, created 2026-02-04 for the Streamable HTTP transport and now Final, therefore reserved Base64 for values that are unsafe as plain ASCII. It declined unconditional encoding of all parameter headers, the option it calls "always encode", even though that option had the least complicated rules.